**Q: EFS card in the Verification Portal says "View", not "Accept terms". Meaning?**

Your company has already applied for Enterprise Frontier Safeguards (EFS), the beta feature you're setting up on Claude Models on Google Cloud (Anthropic managed). Open the application's page and look for **Finish setup**. Clicking it takes you to the terms. If that button is absent, what remains is to wait for the decision on the application.

The other label you might see on the **Enterprise Frontier Safeguards** card is **Apply**, which means the application still has to be submitted.

Should the portal refuse to open at all, or should you lack access for a reason that neither label explains, ask your Anthropic account team or contact Anthropic support.